Switching a TypeScript program from one Claude API streaming style to the other involves moving an `await`. The two forms in the Anthropic TypeScript SDK look like this:

```typescript
const client = new Anthropic();

const events = await client.messages.create({
  model: "claude-opus-5-6",
  max_tokens: 1024,
  messages: [{ role: "user", content: "Hello, Claude" }],
  stream: true
});

const stream = client.messages
  .stream({
    model: "claude-opus-5-6",
    max_tokens: 1024,
    messages: [{ role: "user", content: "Hello, Claude" }]
  })
  .on("text", (text) => {
    console.log(text);
  });
const message = await stream.finalMessage();
```

The first form waits on `messages.create()` directly. The second assigns `messages.stream()` without waiting and awaits only `finalMessage()`, the source of the accumulated message.